**ETL Integrator**

ETL Integrator is a plugin for Claude Code, and its maker is Fibtec Limited. The plugin has a listing in the Claude plugin marketplace on claude.com, where it carries the label "Anthropic verified". The two names play different roles on that listing: Fibtec Limited is credited as the company that made the plugin, while Anthropic's name appears in the verification label.